Enterprises deploying the Model Context Protocol (MCP) may have requirements about fine-grained authorization (Rich Authorization Requests), On-Behalf-Of (OBO) token exchange, managing the lifecycle of tokens, or connecting an identity provider (IdP) using single sign-on (SSO), SAML or OIDC. Such needs are collected as input for the Authorization Interest Group and for related specification proposals (SEPs), with the auth specification work left to that group. The collecting happens in the MCP Enterprise Interest Group, under its Enterprise Authentication and Identity topic.